**Checking which system prompt a thread ran with**

*Agent's acting off. Need to confirm the system prompt from traces. Claude Managed Agents. Where?*

Open the first turn span of the thread and read `gen_ai.system_instructions`. To find that span, group the OpenTelemetry spans by `gen_ai.conversation.id`, which holds the session thread ID, sort by start time, and take the earliest `anthropic.session.turn`.

This requires the Full content mode, the setting that puts prompts and responses on spans. Under the default, Metadata only, the prompt isn't included. Destinations also export only metadata, regardless of mode, if your organization has a HIPAA or FERPA data-handling restriction with Anthropic. With multiagent orchestration on, a session can have several threads, so pick the first turn of the thread you're investigating.